Claude for Outlook in classic Outlook on Windows needs the Reading Pane set to Right or Bottom in the View tab, because Microsoft states that add-ins are unavailable otherwise. Select a message, then select Claude on the Home tab of the ribbon. If Claude is not there, select All Apps on the ribbon and then Claude. With the Simplified Ribbon, All Apps is behind the ellipsis button. For a message open in its own window, look on that window's ribbon.